A developer at a furniture company has a room planner that renders in Claude as an MCP App. Customers have to type a request before it opens, and he wants them to launch it directly.

He needs a global entry point, a mark that lets Claude list the app on the **Artifacts** page. Two things must be present in the tool's `_meta` in the server's `tools/list` result. `_meta["openai/ui"].entrypoints` has to contain `{ "type": "global" }`, and `_meta.ui.resourceUri` has to point to a `ui://` resource.

```json
{
  "name": "open_planner",
  "title": "Room Planner",
  "description": "Open Room Planner.",
  "inputSchema": { "type": "object" },
  "_meta": {
    "ui": { "resourceUri": "ui://planner/home" },
    "openai/ui": { "entrypoints": [{ "type": "global" }] }
  }
}
```

With either piece missing, Claude doesn't list the app and gives no error. Conditions on the connector, the user and the organization also apply.